**Can a developer's broken settings file stop our managed retention period?**

*I administer Claude Code for a team. My understanding is that any settings error pauses transcript cleanup, so one typo in someone's personal settings would defeat our policy. Right?*

Not when your policy comes from managed settings. It's true that Claude Code pauses its retention sweep, the age-based deletion of session data under `~/.claude`, when it can't safely determine the retention period. Managed settings change that picture, though. If managed settings provide `cleanupPeriodDays`, Claude Code runs the sweep at the managed value even when a lower-priority settings file, such as a user's `~/.claude/settings.json` or a project's `.claude/settings.json`, has errors. The sweep is still skipped in sessions run with `claude -p` and `--bare`.